**Interview practice: adding prompt caching to an existing Claude API call**

*Interviewer:* A TypeScript service sends one long document to Claude many times. Where would you begin with prompt caching?

*Candidate:* With automatic caching, because it is the recommended approach. I add `cache_control: { type: "ephemeral" }` at the top level of `client.messages.create`, beside `model` and `max_tokens`. The last cacheable block of the request is then cached without my naming it.

*Interviewer:* Show me.

```typescript
const response = await client.messages.create({
  model: "claude-opus-5-6",
  max_tokens: 16000,
  cache_control: { type: "ephemeral" },
  system: "You are an expert on this large document...",
  messages: [{ role: "user", content: "Summarize the key points" }],
});
```

*Candidate:* The system prompt stays a plain string, so one added line is the whole edit.

*Interviewer:* When would that be too little?

*Candidate:* When I need fine-grained control over what gets cached. Then I use manual cache control, which means attaching `cache_control` to the specific content blocks I pick instead of relying on the top-level field.

*Interviewer:* A colleague prints today's time on the first line of the system prompt. What happens?

*Candidate:* Reuse breaks. Caching is a prefix match: the beginning of the request is compared byte for byte, and a changed byte anywhere in that prefix invalidates everything after it. A value on line one that differs per call spoils the document below it.

*Interviewer:* How do you design around that?

*Candidate:* I freeze the system prompt, send tools in a deterministic order and choose with care where volatile content goes.